**Security asked for a list of secret-related chores for our move to self-hosted Claude Managed Agents 0.20.0. What goes on it?**

Two cleanup tasks. First, releases before 0.20.0 could expose secrets, so check which of your secrets have to be replaced.

Second, find the vaults and credentials that were archived before 0.20.0 and delete them. Archiving wasn't necessarily enough to clear them, and their secrets can stay in your database or your secret manager until you delete the archived items. This deletion doesn't have to fit inside the maintenance window: you can do it either before or after the upgrade.